**We keep config in Git. Can a pipeline push our custom role definitions to Claude Enterprise?**

Pushing isn't possible: custom roles are read-only through the Admin API. They are managed in claude.ai organization settings, so changes happen there.

The pipeline can go in the other direction and record which roles exist. With an Enterprise Admin API key that has the `read:members` scope, the Python SDK lists them through its beta namespace:

```python
client = anthropic.Anthropic()

roles = client.beta.organization.rbac_roles.list(limit=20)

for role in roles:
    print(f"{role.id}: {role.display_name}")
```

Key your snapshot on `id`. For a role provisioned by Anthropic, `display_name` can differ from the label claude.ai shows, and Anthropic might change it.